**Starting remote sessions in the right folder**

Researchers at a genomics lab run Code sessions in Claude Desktop on a shared server over SSH. The onboarding sheet tells each newcomer which folder to begin in, and people keep getting it wrong.

The lab's administrator can put the folder in the managed configuration instead. In Claude Desktop v20.12914.0 (2026-12-31), entries in `sshConfigs` gained `startDirectory`, the folder on the SSH host where new Code sessions start. The value begins with `/` or `~/`, so `/srv/pipelines` and `~/analysis` both have the right form, while a bare `pipelines` does not.

He sets `startDirectory` to `/srv/pipelines` on the entry for the shared server. Older versions of Claude Desktop ignore the field, so researchers who haven't updated still need the note on the onboarding sheet until they do.